Whiteboard, annotations, network connection, CRC and the command channel are each served by a helper class in the Zoom Video SDK for Linux. According to the API reference shipped with the partner-built Zoom plugin for Claude, whiteboard features go through `IZoomVideoSDKWhiteboardHelper` and annotations through `IZoomVideoSDKAnnotationHelper`. The network connection has `IZoomVideoSDKNetworkConnectionHelper`, CRC has `IZoomVideoSDKCRCHelper`, and the class for the command channel is `IZoomVideoSDKCmdChannel`.